A value creation analyst spots an opportunity to sort incoming customer support tickets automatically at a portfolio company. Then an old board deck reveals that the support team trialed much the same idea earlier and dropped it. She has to decide whether to put it on her list again.

Anthropic's ai-readiness skill, in the private-equity plugin of its financial-services GitHub repository, covers this case in four words: "Failed pilots are signal." If management already tried something and it didn't stick, the skill tells Claude to find out why before proposing the same thing again. The abandoned trial counts as information about the company, so learning the cause comes first.

The skill scans quarterly updates, board decks and financials across portfolio companies to rank AI opportunities. For the ticket-sorting idea, the order of work is to establish why the earlier attempt ended and only then consider repeating the proposal.